The Amplitude connector's listing in the Claude marketplace names 24 tools. Every tool name starts with one of seven prefixes: `get_`, `manage_`, `query_`, `render_`, `run_`, `search_` or `use_`. Examples include `get_amplitude_charts`, `manage_amp_events`, `query_amplitude_data`, `render_amplitude_chart`, `run_amp`, `search_amp_entities` and `use_amp_flags`, one for each prefix.